An address becomes openable for an agent on Claude Managed Agents (beta) once it has turned up in the right place. It may be in a user's message (relayed end-user text qualifies), in a `user.define_outcome` description, or as a web search result's address. It may be spelled out in full on a previously fetched non-PDF page, or sit in a directly called custom tool's result that is not flagged `is_error: true`. These are the sources `web_fetch` honors. Dropping the prefix, as in `example.com/docs`, can still work, while worded links like "Contact support" may not.